**Context compaction: definition and trigger**

Context compaction, in Claude Managed Agents, is the automatic condensing of a session's history. A session is a stateful interaction with an agent, and its history accumulates as the conversation continues. The trigger is the session approaching the maximum context. At that point the API itself condenses the history so that the interaction can keep going. Compaction is one of the built-in session features, listed together with prompt caching and extended thinking.